**The Claude Financial Data Analyst quickstart**

Anthropic's claude-quickstarts repository on GitHub collects starter projects, called quickstarts, that developers can build on and customize when they write applications for the Claude API. One of them, kept in the `financial-data-analyst` folder, is the Claude Financial Data Analyst. It is a Next.js application that joins Claude's capabilities to interactive data visualization, so that a user can analyze financial data by chatting. Two models power its data analysis: Claude Haiku 4.5 and Claude Sonnet 5.5.

Data reaches the application through file uploads in several formats. Text and code files are accepted, including .txt, .md, .html, .py and .csv. Images are accepted too. PDF documents come with a condition: a regular PDF that contains text works, but scanned documents are not supported.

The README groups the assistant's financial work into three kinds of task.

1. *Data extraction and analysis.* The user uploads financial documents, and the assistant helps to extract key metrics and to analyze trends and patterns.
2. *Visualization creation.* The assistant generates charts based on the data, customizes visualizations and compares multiple metrics.
3. *Interactive analysis.* The user asks questions about the data, requests specific visualizations and gets detailed explanations.

A single conversation can touch all three kinds. A user might upload a .csv file of financial figures, ask for its key metrics, request a chart that compares several of them, and then ask for an explanation of a trend that the chart shows.